**Is Claude Sonnet 5.6 just Claude Sonnet 5.5 with fresher knowledge? The spec sheets look identical to me.**

The top lines do match: both cost $2 input and $10 output per million tokens, with a 1M-token context window and 128K max output. The knowledge cutoff moves from June 2026 on Claude Sonnet 5.5 to October 2026 on Claude Sonnet 5.6, but two more things change.

First, adaptive thinking (the model deciding how much to think) is always on for Claude Sonnet 5.6, while Claude Sonnet 5.5 lets you turn off up-front thinking. Second, the default of the effort parameter on the Claude API is `medium` for Claude Sonnet 5.6 and `high` for Claude Sonnet 5.5. Code that never sets effort will run at a different level after the switch.